**Web work in Cowork without borrowing Chrome**

Checking a page or filling out a form during a Cowork task does not require Claude to borrow the user's Chrome browser. Anthropic gave Cowork a browser of its own for this purpose, so that Claude can carry out the web portion of a task there. The built-in browser was announced in Anthropic's changelog under the title "Claude gets its own browser in Cowork."